**Keeping the whole 1M window**

Hannah leads a research software group whose developers load long simulation logs into Claude Code. After updating, they noticed their terminal sessions compacting well short of the 1M tokens they expected, and several began restarting work in smaller pieces.

The group signs in to a Claude apps gateway through `/login`. Those terminal sessions use the 1M context window for Opus 4.7 and later, Sonnet 5 and later, Haiku 5.5, and the Fable models, but from Claude Code v2.1.334 they compact by default near the auto-compact window tuned for the model, 400K tokens.

The administrator can keep the full window centrally. The organization's `modelSettings` entries go in the `cli` block of the matching managed policy in `gateway.yaml`, or in the `code` block if the file uses that key. The gateway reads its file once at startup, so the edit needs a restart.